When did this session go idle? The answer is in the body of the Claude Managed Agents (beta) webhook, not in the `webhook-timestamp` header, which only marks when a delivery attempt was signed. All events share the structure shown here, with the event type, resource ID, organization and workspace nested under `data`. In this example the event happened at 14:05:22 UTC, a time held in `created_at` (`CreatedAt` in C# and Go, `createdAt` in Java and PHP).

```json
{
  "type": "event",
  "id": "whe_...",
  "created_at": "2026-03-18T14:05:22Z",
  "data": {
    "type": "session.status_idled",
    "id": "sesn_...",
    "organization_id": "...",
    "workspace_id": "..."
  }
}
```